**Q: Is the thinking display setting still beta in C#? Also, any way to see token counts for thinking while a response streams?**

The thinking display setting left beta in the Anthropic C# SDK with version 12.10.0 (2026-03-31), which made it generally available.

For counts during streaming, version 12.23.0 (2026-05-21) added support for the `thinking-token-count` beta. It gives estimated tokens in thinking block deltas, the incremental pieces of a thinking block that arrive when streaming. Two limits are worth keeping in mind: the numbers are estimates, and the feature was added as a beta, unlike the display setting. A project on a version from 12.10.0 through 12.22.0 has the generally available display setting but predates `thinking-token-count`.